Two paths lead out of the fallback case in connector sign-up with Claude, a Beta Service. One is the Claude button, after which your authorization server sends its sign-in request to Claude. The other is any different login method, after which the person sees your permission screen (the page that grants an OAuth client access to their account). Both paths start on your login page, shown to logged-out people whose request from Claude lacks `idp_hint=claude`. Keep it functional, since some people are never offered the **Continue with Claude** dialog box.